As a health check, a ferry operator's deploy pipeline reads each of Claude's configurations and writes the same values straight back, expecting success. Two of them fail on every run.

The pipeline writes to Bundles (sets of instructions, repositories, plugins, credentials, and domain entries) through the Claude Tag API, a beta open to Claude Enterprise organizations only. Two Bundle errors return status `400` even when the request would change nothing:

* `bundle_on_call`: the Bundle belongs to the organization's on-call setup.
* `bundle_attachment_not_supported`: the Bundle has an attachment that the API doesn't support editing.

In both cases the change is made in claude.ai, so the pipeline should skip those Bundles when it sees either value in `error.details.error_code`. One exception applies: a Bundle with an unsupported attachment can still have its credentials deleted with the API.